`ToolUseBlock` and `ServerToolUseBlock`, the non-beta tool use blocks in the Claude API Java SDK, have no `.input()` method. Their input is read through `._input()` and converted to a Java type:

```java
block._input().convert(Map.class);
block._input().convert(MyInput.class);
```

Here `block` is either block type, and `MyInput` is your own type, which is a record or has `@JsonProperty` on its fields. The beta `BetaToolUseBlock` differs: it has `.input(MyInput.class)`.